**Audience of the Claude Code ROI Measurement Guide**

The Claude Code ROI Measurement Guide, kept in the GitHub repository anthropics/claude-code-monitoring-guide, addresses readers at two scales: the individual developer and the person managing a large engineering team. ROI here means return on investment. For either reader, the guide's README says it "provides the tools and metrics needed to make data-driven decisions about AI coding assistance."